The Autoprovisioning section of the Claude app in the Google Admin console is where SCIM provisioning from Google Workspace to Claude is turned on, for Enterprise plans and eligible Console organizations. The admin clicks "Configure autoprovisioning," which may first need enabling in Google Workspace admin settings. Next come the Endpoint URL and Access token, both taken from the WorkOS setup flow in Claude's organization settings. The admin maps the `primaryEmail` attribute to the Claude email field, enables provisioning, and saves.